A homework-research helper for a tutoring company never built script execution into its browser, and it opens nothing but normal web links. The developer wonders what to send back if Claude, running on `claude-haiku-5-5`, asks for either forbidden thing.

Both cases are plain failures in the Claude API's browser use tool (`browser_toolset_20260801`), whose calls the application runs itself. The application returns a `tool_result` with `is_error: true`, `"toolset_name": "browser"` and a sentence stating the refusal. For a member tool (one of the toolset's individual actions) that is disabled or unimplemented:

```json
{
  "type": "tool_result",
  "tool_use_id": "toolu_013h2Q55HcNwVyapSpy2s5ZG",
  "toolset_name": "browser",
  "is_error": true,
  "content": "Error: javascript_exec is not enabled in this environment."
}
```

For a navigation refused because of its URL scheme, the shape is identical and the text can read `Error: Navigation refused. Only http and https URLs are allowed.` Neither result carries a `browser_state` block.